**If I rerun the Windows profile grant without listing my earlier exclusions, do they silently vanish?**

They do not. Anthropic Sandbox Runtime on Windows (alpha) records persistent exclusions, the paths kept out of the user-profile read grant for every session, together with the grant, and they stay excluded on later runs that do not name them. To change the set you added, pass `replaceExclusions: true`, or `--replace-excludes` on the command line; the list you give then becomes the whole added list. That option only touches your additions. The built-in exclusions that ship with the runtime cannot be removed by this option or by anything else.